**What mechanism lets Claude open only one of an Agent Skill's reference files and skip the others?**

The filesystem-based model does. A Skill's files live on a filesystem, and Claude selectively loads what each task requires. That behavior is called progressive disclosure. Consider this Skill:

```text
bigquery-skill/
  SKILL.md          (overview, points to reference files)
  reference/
    finance.md      (revenue metrics)
    sales.md        (pipeline data)
    product.md      (usage analytics)
```

A user asks about revenue. Claude reads `SKILL.md`, finds the reference to `reference/finance.md`, and calls bash to read that file alone. Meanwhile `sales.md` and `product.md` remain on the filesystem and consume zero context tokens until they're needed.